**Where did the skills, plugins and connectors tables in Settings go? My onboarding notes for our company's Claude Desktop deployment still point there, and I can't find Memory either.**

Those notes describe the older layout. For third-party (3P) deployments, Claude Desktop v2.2553.0 (2026-09-17) updated Customize to a full page that took the place of the old tables in Settings. It has redesigned Skills, Plugins and Connectors lists with search, an Add menu and a page for each item. The same release moved Memory under Settings. On v2.2553.0, open Customize for skills, plugins and connectors, and open Settings for Memory.